**Q: How strict is the litigation-legal deposition-prep skill about quotation marks?**

Very strict: verbatim quotes from the record must be verbatim. The deposition-prep skill in Anthropic's litigation-legal plugin tells Claude never to put quotation marks around words attributed to opposing counsel, the witness, another deponent, the court or any record document unless it has the exact passage in front of it and can cite to it. The reason concerns impeachment, where a lawyer confronts a witness with material such as a prior statement. According to the skill, an invented prior statement destroys the impeachment the moment the witness disavows it and the transcript doesn't back the lawyer up.